A product lead sees one test case drop from full marks to half after a code change, and she is ready to revert on that basis. Before doing so she should ask how many times each task was run. The README for the recorded support-desk run in Anthropic's `anthropics/single-agent-loop-kit` repository (`examples/support-desk/example-run/`) makes this point about its own data.

That 2026-10-08 run used two reps, or repeated passes over each task, per variant. The README calls this thin: "One flip moves a task by half." With only two attempts, a single attempt going the other way shifts the task's score by half. Its advice is to use three or more reps when a decision rests on a single task. If her revert depends on that one case and it was run twice, she should rerun with at least three reps before deciding.